Create Bundle Credential, the beta Claude API endpoint that stores a secret on a Claude Tag Bundle, does not try the secret against the outside service. It also never gives the secret back, and neither does any other response. The values that are never returned are the header values of a `bearer` credential, the `username` and `password` of a `basic` credential, the `key` of a `gcp_service_account_key` credential and the `private_key` of an `oauth2_jwt_bearer` credential.